Mei maintains an open-source library, and her Claude Code cloud sessions keep reporting that the setup script failed. The script is long, and she has been deleting lines one at a time to guess which is at fault.

Two small shell edits replace the guessing. Adding `set -x` at the top of the script shows which command failed. Appending `|| true` to a command that isn't critical stops that command from failing the whole script.

```bash
set -x
./install-deps.sh
./fetch-optional-samples.sh || true
```

Here the two `.sh` files are Mei's own scripts. The dependency install stays strict, while the optional sample download can fail without giving the setup script a non-zero exit status. Mei uses `|| true` only on non-critical commands. After editing, she starts a new session so the script runs again.